# Questions about editing Claude Code skill files

These answers concern `SKILL.md`, the file that defines a Claude Code skill, and its frontmatter, the YAML settings between the `---` markers.

**Can I put a title or note above the frontmatter?**
No. The opening `---` belongs on the very first line. When it is anywhere else, Claude Code reads the whole file as skill content, including the `---` markers.

**Does a YAML error disable the skill?**
Not reliably. A skill with invalid YAML between its markers can still load, and it can do so without limits such as `disable-model-invocation`, the field that stops Claude from triggering a skill automatically.

**Must boolean fields say `true` or `false`?**
Those work, and so do `yes`, `no`, `on`, `off`, `1` and `0` in any letter case. This line is valid:

```yaml
disable-model-invocation: ON
```

**Do my files in `.claude/commands/` use the same fields?**
Nearly. A command file takes every skill frontmatter field except `name` and `paths`.

**How long should the instructions be?**
Keep them concise. Loaded skill content stays in context across turns, so each line costs tokens again and again. Write what Claude should do, skip the account of how or why, and trim the body by the same standard you would use for CLAUDE.md.